**Decision guide: which Claude Console setting guards against unexpected Claude API usage?**

Anyone who obtains and uses your Claude API key incurs charges on your behalf, much as with a stolen credit card number. Keys frequently leak through plaintext commits to public GitHub repositories or by being entered into third-party tools. The Claude Console has safeguards against the unexpected usage that can follow, and the one to configure depends on your organization's rate limit type.

**If your organization has custom rate limits,** set two things:

- Spend limits, on the Spend limits page (platform.claude.com/spending/spend-limits)
- Workspace rate limits, on the Rate limits page (platform.claude.com/spending/rate-limits)

Both protect against unexpected usage caused by a leaked key or an errant script.

**If your organization has standard rate limits,** turn on and configure auto-reload on the Billing page (platform.claude.com/spending/billing). Auto-reload lets you pick a threshold at which the card on file is charged automatically to replenish usage credits. Think carefully about its limits, since they do two jobs: they keep service continuous, and they act as a safeguard when a leaked key or a mistake in your code drives usage unexpectedly high.

**With either type,** Anthropic recommends looking at activity on your keys regularly. Two Console pages serve this purpose: the Logs page (platform.claude.com/logs) and the Usage page (platform.claude.com/usage).

| Situation | What to do | Console page |
|---|---|---|
| Custom rate limits | Set spend limits and workspace rate limits | Spend limits, Rate limits |
| Standard rate limits | Configure auto-reload | Billing |
| Any organization | Review activity regularly | Logs, Usage |